**I thought Claude's prompt caching in Java was only for text blocks. Is there really nothing for tools or for the request itself?**

Text blocks aren't the only place. The Claude Java SDK accepts a `CacheControlEphemeral`, its prompt caching marker, on two more builders besides `TextBlockParam.builder()`. One is `MessageCreateParams.Builder`, which has a top-level `.cacheControl(CacheControlEphemeral)` call. The other is `Tool.builder()`, where a tool definition takes `.cacheControl(CacheControlEphemeral)` as well.

Here is the top-level form:

```java
MessageCreateParams params = MessageCreateParams.builder()
    .model("claude-opus-5-6")
    .maxTokens(16000L)
    .cacheControl(CacheControlEphemeral.builder().build())
    .addUserMessage("Hello")
    .build();
```

The method name and argument type are the same in all three places. `CacheControlEphemeral` is imported from `com.anthropic.models.messages`.